Tomás, a finance engineer, is tired of clicking through menus each month and wants a script to produce his close reports and fetch the files.

The tres-report-advisor skill in the TRES Finance plugin for Claude Code describes how to do this through the TRES MCP GraphQL API, in three steps. First, call `availableReportTypes` to confirm that the report exists and to read its `exportType` and `entitiesType`. Second, run the export mutation that matches that `entitiesType`; a `LEDGER` report, for example, uses the `transaction` export. Third, poll the `report` query until it returns `status=DONE`, and then use the `link` field. Tomás's script has to wait on that status before reading `link`, so it loops on the `report` query until the value appears.